**Comparing two agents, then drilling into individual runs**

*We have a research agent and a coding agent in Claude Managed Agents. I'd like to compare them first and then see which individual sessions were heavy. Where do I look?*

For the comparison between agents in Managed Agents (beta), you have two routes. In the Claude Console, open the Usage page (`platform.claude.com/spending/api-usage`) and set **Group by** to **Agent**, which shows token usage for each agent. Programmatically, call the Usage and Cost Analytics API and group by `agent_id`.

For the second step, stay in the Usage and Cost Analytics API and change the grouping to `session_id`. That gives you usage for each session, so the heavy runs of the research agent or the coding agent stand out.